**From keystroke to event: how approvals and messages reach a Managed Agents session**

A person steers a Claude Managed Agents session by sending it events. The `ant beta:sessions connect` command turns actions in its terminal view into three kinds of them.

The first is `user.message`, which carries whatever you typed when you press Enter. Because Enter sends, a longer message needs a different key for line breaks: Alt+Enter or Ctrl+J. The second is `user.interrupt`, which Esc sends while the agent is running. The third, `user.tool_confirmation`, records your decision about a tool call that is waiting for approval.

A call waits for approval in two circumstances. One is an `always_ask` policy. The other is the `auto` policy, in cases where the server reaches no determination. In either case the input line is replaced by the prompt **Allow tool call?** with three options: **Yes**, **No**, and **No, and tell the agent why**.

Suppose an agent proposes a tool call that targets the wrong directory. Selecting the third option and typing "Use the staging directory" produces a `user.tool_confirmation` event whose `deny_message` holds that text.

These interventions are available in both of the command's modes. The default is the terminal view, which requires an interactive terminal:

```bash
ant beta:sessions connect sesn_011CZkZAtmR3yMPDzynEDxu7
```

The alternative opens the Claude Console's session viewer in a browser:

```bash
ant beta:sessions connect sesn_011CZkZAtmR3yMPDzynEDxu7 --web
```

From the browser you can likewise send messages, interrupt the agent, and allow or deny a tool call. The key bindings described above are those of the terminal view.